A project tag is a label on a claude.ai project, made of a key such as `cost_code` and a value such as `CC-4410`. In Usage and Cost Analytics API reports by project tag, usage is counted toward whichever value the project held when that usage occurred. Adding a tag afterward leaves earlier usage where it was, so tag each project before work begins in it. Grouping by project tag is in beta for Claude Enterprise organizations with access to project tags.